**"Use Webhooks Instead of Polling" (Zoom plugin)**

"Use Webhooks Instead of Polling" is a best practice in the rate-limiting guide of the partner-built Zoom plugin in Anthropic's knowledge-work-plugins repository. It advises against asking Zoom repeatedly for meeting status changes, for example on a 60-second `setInterval`. The recommended pattern is an endpoint that receives webhook events, handles each one and answers with HTTP 200. For the webhook implementation the guide refers readers to zoom-webhooks.

```javascript
// DON'T: Poll for meeting status changes
setInterval(async () => {
  const meetings = await zoom.request('GET', `/users/${userId}/meetings`);
}, 60000);

// DO: Receive webhook events
app.post('/webhook', (req, res) => {
  handleEvent(req.body);
  res.status(200).send();
});
```